**What can be configured per Slack channel**

To give Claude standing guidance in a Slack channel, write as many as 8,192 characters in `instructions`, which Claude reads each session. The starting model for new sessions is `model`, the place sessions run is `environment_id`, and on or off is the boolean `enabled`. Behavior around guests and other companies falls to `guest_policy`, while reply timing falls to `reply_mode`. All six go inside the `settings` object of the Claude Tag API (beta, Claude Enterprise plan), though a given channel or organization may not offer every value.

```json
{"settings": {"enabled": true, "instructions": "Answer in the language of the question."}}
```